`inference.credentials.assertion.auth` says how a self-hosted Claude Managed Agents server authenticates to the HTTP callback of the `oauth_exchange` supplier. A client certificate looks like this:

```yaml
auth: { type: mtls, cert_file: /etc/callback/client.pem, key_file: /etc/callback/client.key }
```

A bearer token read from a file looks like this:

```yaml
auth: { type: bearer_file, token_file: /etc/callback/token }
```

On Kubernetes, store the certificate files and any client secret in a Secret, and set the chart's `server.extensionFiles.secretName` to its name. Then give `cert_file`, `key_file`, and `secret_file` paths under `/run/cma-server/extension-files/`.